The GrowthBook MCP Server, available through the Growthbook plugin in the Claude marketplace, includes three tools for defaults and one for documentation. The defaults tools get defaults, set user defaults and clear user defaults, and the remaining tool searches the GrowthBook docs:

```
get_defaults
set_user_defaults
clear_user_defaults
search_growthbook_docs
```